A developer building an internal tool for market analysts wants them to ask a research agent a question and then follow up in the same conversation. He is unsure whether he must open a conversation first, and whether each reply repeats everything said earlier. The hosted research agent in Anthropic's claude-cookbooks repository (`claude_agent_sdk/hosting/`) uses one endpoint for both first and later messages:

```
POST /sessions/{session_id}/messages
     Body: {"prompt": "<user message>"}
     → 200 text/event-stream
```

The server resumes the session named by `session_id` if it exists and creates it if not, so he sends the first question and every follow-up to the same path with the same ID. The response is a stream of events that contains only the new turn's events, not history. His tool should therefore not expect earlier turns to arrive again with each reply.